The freedom-to-operate skill `fto-triage`, in Anthropic's ip-legal plugin, never concludes "no infringement." It allows three outcomes instead. The first is "Product practices every element of Claim X as written; attorney review required before proceeding." The second is "One or more elements are not clearly present; attorney review required to assess literal infringement and doctrine of equivalents." The third is "Claim construction is dispositive on element [Y]; attorney construction required before proceeding."